**Decision Guide: Should This Research Idea Survive Review?**

The scientific-problem-selection skill in Anthropic's Bio-Research plugin includes an Intuition Pumps workflow for generating research ideas. Once ideas exist, Phase 3 tests them critically against five common traps, numbered in this order: The Truffle Hound, Applying Existing Tool to New System, Jumping on the First Idea, Too Many Fixed Parameters, and Too Few Fixed Parameters. This guide covers the first three.

**Is the question driven by biological curiosity or by what you are technically capable of?**
If capability is the driver, you may be in the Truffle Hound trap: becoming so good at one system or technique that you fail to ask questions of biological import. The skill labels "What is the role of p190 RhoGAP in wing development?" as bad and offers a better version: "How do signaling pathways and cytoskeleton coordinate to control wing development?"

**Are you bringing an established tool to a new system?**
A plan such as "Let's use CRISPR in my organism" can be valuable, but it risks crowding and incrementalism. It works if you are enabling a field that truly needs the capability. It fails if the tool is already widely applied, because the contribution will be incremental. Ask whether the application opens new biological questions or just extends existing observations.

**Have you critically evaluated at least 3-5 alternative approaches?**
If not, you may be Jumping on the First Idea, which means treating ideas with reverence instead of skepticism. The skill warns that confirmation bias sets in quickly. Its advice is to regard new ideas as leeches trying to steal your time, to look for the warts, and to develop several ideas in parallel so that you can comparison shop.